A consultant who helps small finance teams adopt software is comparing tools, and she wants to know what accounting know-how comes packaged with Anthropic's offering, beyond the commands that users type.

Anthropic's Finance & Accounting plugin, in the repository anthropics/knowledge-work-plugins, bundles six skills. Each one covers the methods and practices for an area of finance work:

- `journal-entry-prep` for preparing journal entries
- `reconciliation` for reconciliation methodology
- `financial-statements` for statement formats
- `variance-analysis` for decomposing variances
- `close-management` for the month-end close
- `audit-support` for SOX 404 control testing

The skills are listed separately from the plugin's five slash commands. Two names appear in both lists: `reconciliation` and `variance-analysis` are skills, while `/reconciliation` and `/variance-analysis`, written with a slash, are commands.